An e-learning company has not settled on a cloud, yet its quiz-analytics feature ships next month. Claude should pull scores for each class, aggregate them in code, and report only the weakest topics. The developer wants a model that survives a later platform move.

Programmatic tool calling does the aggregation: Claude writes code that calls the score tool in a code execution container, using tool version `code_execution_20260120` or later on the Messages API.

Fifteen models support it on all four platforms, namely the Claude API, Claude Platform on AWS, Claude Models on Google Cloud (Anthropic managed), and Microsoft Foundry (hosted on Anthropic):

- Claude Fable 5.2, 5.1, and 5
- Claude Opus 5.6, 5.5, 5, 4.8, 4.7, 4.6, and 4.5
- Claude Sonnet 5.6, 5.5, 5, and 4.6
- Claude Haiku 5.5

Any of these is portable. No Claude Mythos model is among the fifteen.